A project manager at an architecture office has finished working with an outside vendor and wants to remove the Claude Tag rule that let sessions reach the vendor's host. She asks whether removing it will automatically cut the host off. The removal is done with Delete Bundle Domain, a beta endpoint of the Claude API. A Bundle Domain is a rule in a Bundle that allows or blocks requests, and this call deletes one:

```
DELETE /v1/organizations/claude_tag/bundles/{bundle_id}/domains/{domain_id}
```

Deleting an allow rule does not itself create a block. Requests that the deleted Bundle Domain allowed or blocked are then decided by what else covers them. She should therefore check which other rules cover the vendor's host before assuming that it is unreachable. The same applies in reverse when the deleted rule was a block.